Kwame's consultancy agent needs to post messages, log client notes and schedule calls, none of which are connected yet. He doesn't want to invent every payload format from nothing.

The mock-connectors reference in Anthropic's launch-your-agent skill, a Claude Code skill for Claude Managed Agents, supplies template JSON schemas for typical endpoints:

- `slack.post_message`
- `email.create_draft` / `email.send`
- `issue.create` (Linear / Jira / GitHub Issues)
- `webhook.post` (the founder's own backend)
- `calendar.create_event`
- `crm.create_note`
- `broker.place_order` (mock or paper only)

Each schema can serve as the payload shape for the outbox mock, where would-be actions are written to files, and/or as the `input_schema` of a custom-tool mock. The templates are trimmed to the fields that matter and are meant to be extended to fit the founder's real system. Kwame would start from the Slack, CRM and calendar templates and add whatever fields his own tools need.